The "% of Net Revenue Method" is how the 3-statement-model skill's formula reference, in Anthropic's anthropics/financial-services repository, forecasts five cost lines: Cost of Revenue, sales and marketing (S&M), general and administrative (G&A), research and development (R&D) and stock-based compensation (SBC). Every line has its own percentage assumption.

```
Cost of Revenue (Forecast) = Net Revenue × Cost of Revenue % Assumption
S&M (Forecast)             = Net Revenue × S&M % Assumption
G&A (Forecast)             = Net Revenue × G&A % Assumption
R&D (Forecast)             = Net Revenue × R&D % Assumption
SBC (Forecast)             = Net Revenue × SBC % Assumption
```